Tomasz, a physics graduate student, keeps his data-analysis scripts on GitHub. He would like a plotting function changed, and he would prefer not to open a command-line window to get Claude started on it.

With Claude Code on the web, he does not have to. The feature, later renamed cloud sessions, lets a developer kick off coding sessions without opening a terminal. There are two steps on his side. He connects his GitHub repositories, and he describes what he needs. Claude then handles the implementation.

As for where to begin, Anthropic's announcement of October 20, 2025 sent users to claude.com/code to connect a first repository and start delegating tasks. For Tomasz, that meant connecting the repository that holds his scripts and writing out the change he wanted in the plotting function.